The demo harness for autonomous scanning that accompanies Anthropic's guide "Using LLMs to secure source code" (May 27, 2026) includes a reference sandbox, described in the harness `README.md`. In this implementation, agents and targets run in gVisor-isolated containers, and egress is locked to the model API. The target is built from a Dockerfile pinned to a specific commit, and the script `setup_sandbox.sh` handles the setup phase.